**We have both a Claude Console org and a claude.ai Enterprise org. Does API management of the IP allowlist cover both? Also curious where Security center stands.**

Both kinds are covered. On December 9, 2026, the Admin API added a way to read and replace the IP allowlist of a Claude Console organization or a Claude Enterprise (claude.ai) organization. The capability launched in beta. The two operations are read and replace, so read the current allowlist before you send a replacement. The guide "Manage the IP allowlist with the Admin API" gives the credentials, the beta header, and the limits.

Security center moved the other way on the same date: it left beta for Claude Enterprise organizations on December 9, 2026.